**Q: Now that Claude Code has network secrets, I assume environment variables are gone from cloud environments and I have to move my keys over. Right?**

No, environment variables still work in Claude Code cloud environments. Network secrets were added as a second option. The difference is exposure: anyone who uses an environment can read its variables, so a key stored as a variable is readable by those users. A network secret, which is an API key or token stored on the cloud environment, keeps the key out of the session's virtual machine (VM). Claude can still use that key to call the API without seeing it.